**Q: What does `token_vault_connect_mode` mean, and why don't I get it on disconnect events?**

It tells you how a token vault credential sign-in was completed. On the `integration_user_connected` activity returned by the Claude Compliance API (`GET /v1/compliance/activities`), the field takes one of these values:

- "authorization_server": the user signed in at an authorization server that an administrator provided.
- "mcp_server": the user signed in at a tool server that the organization has not registered as a connector.

The field is an optional string and may be null. You don't see it on disconnects because the `integration_user_disconnected` activity has no such field. That activity describes the integration through `integration_type`, `mcp_server_id` and `mcp_server_name`, while the sign-in mode appears only on the connect activity.